**Where `bareElicitationCapability` goes in `.mcp.json`**

`bareElicitationCapability` is a per-server field in Claude Code (v2.1.281 or later) for Model Context Protocol (MCP) servers on Java MCP SDK 0.11.0 through 0.17.0 that reject Claude Code's elicitation capability. In `.mcp.json` it sits inside the affected server's own entry:

```json
{
  "mcpServers": {
    "inventory": {
      "type": "http",
      "url": "https://mcp.example.com/mcp",
      "bareElicitationCapability": true
    }
  }
}
```

Here it applies to the HTTP server named `inventory`. Restart Claude Code after the edit, and delete the field when the server has been upgraded.